Three credential sources let a PHP script authenticate to Claude Managed Agents with no key in its code. A developer can set `ANTHROPIC_API_KEY`, set `ANTHROPIC_AUTH_TOKEN`, or rely on an `ant auth login` profile from the Anthropic CLI. The Anthropic PHP SDK picks credentials up from the environment when the constructor receives no arguments. That makes `new Client()` the preferred choice on a local development machine, ahead of hardcoding a key.

```php
use Anthropic\Client;

// Resolves ANTHROPIC_API_KEY, ANTHROPIC_AUTH_TOKEN, or an `ant auth login` profile
$client = new Client();
```